**Q: Can I allow one outside host so previewed pages in Code can pull scripts from it? Any side effects?**

Yes. In Claude Desktop on third-party (3P), an administrator adds the host to `allowedEgressHosts`, the egress allowlist. Pages that a user previews in a Code session, such as one served by a local development server, can then load scripts, fonts, or data from it. Where sessions run on the device and the list is set without `*`, the app otherwise blocks such requests to hosts other than `localhost` and the listed ones.

The side effect is that the same entry opens that host to the agent's shell. Shell commands in Claude Code's sandbox reach the hosts on the list, so they can reach the newly added one as well.